**Q: At what point do I stop waiting and escalate a `human_review_exemption_not_approved` refusal? I don't want to bother Anthropic if it clears up on its own.**

Look at two features of the customer's Enterprise Frontier Safeguards (EFS) approval: `storage` and `human_review_exemption`. Two causes of the 400 approval errors in a workspace with EFS on involve them, and each comes with a wait of a few minutes.

- If either feature still reads `inactive` after a few minutes, follow the fix for an inactive feature. It starts by checking whether you marked the customer while you had only the zero data retention (ZDR) terms.
- If both features read `active` and refusals continue a few minutes later, ask your Anthropic account team.